A finance controller at a sporting goods seller keeps seeing money tied up in unsold stock, while the web team complains that too few visitors buy anything. He wonders whether AI has touched either problem yet or whether it is all still ahead.

The foreword to Anthropic's "The enterprise AI transformation guide for retail" says that AI is already transforming retail operations, and its two examples match his two complaints. On the stock side, better demand forecasting is reducing inventory carrying costs, meaning the expense of holding goods until they sell. On the website side, personalized experiences are increasing on-site conversion rates, the share of visitors who go on to purchase. Each example pairs a method with a measure, so the controller can raise forecasting with the inventory planners and personalization with the web team, citing both as Anthropic's description of changes under way.